Wei is wrapping his cloud provider's deployment API in a Model Context Protocol (MCP) server. That API never waits: it returns a job number immediately and finishes the rollout later. His current tool loops inside the request, checking the job until it is done, which keeps the MCP client hanging.

When a server fronts a system that already uses job IDs, such as cloud deployments, async APIs or queued work, MCP Tasks maps onto it directly. The pattern has two steps: return a task when the external job is created, and resolve the task when the job completes.

In Wei's server, `tools/call` starts the deployment and answers with a `CreateTaskResult` containing a `taskId`, for clients that declared the `io.modelcontextprotocol/tasks` capability. The client polls `tasks/get` during the rollout. When the provider's job finishes, his server marks the task `completed` and places the output in `result`.